Returning results from a self-built tool search in the Claude API involves two rules. First, every tool named in the results has a matching definition in the request's top-level `tools` parameter, usually marked `defer_loading: true` so that it stays out of context until discovered. Second, the reply avoids `tool_search_tool_result`, which is the internal server-side format of Anthropic's built-in search. The format to use is always the ordinary one: a `tool_result` whose content array holds `tool_reference` blocks.